**Q: We've built on the Anthropic API for a while and are now adding Claude for Work seats. Does anything we send through either one end up training Anthropic's models?**

Not unless you opt in. Anthropic does not use the data you share through its commercial products to train its models, and both the Anthropic API and Claude for Work (Team or Enterprise plan) count as commercial products. The exception is the Development Partner Program: if you choose to participate in it, the no-training statement no longer applies in the same unconditional way. Participation is your choice. This answer is limited to commercial products. Claude Free, Pro and Max are consumer products, including when accounts on those plans use Claude Code, and they are addressed separately.